Strict typing is the house style at a train timetable assistant, and a developer's first schema for records of Anthropic staff views demands a message ID, a fixed type and a parent on every row. That schema is too tight for Access Transparency events. An `anthropic_access` activity on the Compliance API Activity Feed identifies the viewed content in `resource_details`:

```json
{ "type": "message", "id": "msg_1234ABCD" }
```

Three parts need loosening. The `id` is a string or null. The `type` is currently only `message`, but the enum is extensible, so unknown future values shouldn't break the parser. The `parent` field, meant for something like the conversation ID containing a message, is `null` or omitted until resources with parents are supported. The developer makes `id` nullable, `parent` optional, and `type` open to new values.